**Our code creates a session first and then sends the outcome event, because I believed outcomes could only go to an existing session. Can that be shortened?**

It can be a single call. Claude Managed Agents lets you start an outcome-driven session by placing one `user.define_outcome` event in the `initial_events` array of the session create request. That replaces the two steps of creating the session and then sending the event. Two rules apply: the event must include its `rubric`, and the list may contain only one `user.define_outcome`. Breaking either rule returns a 400. Since the array is non-empty, the agent loop begins right away and the session is created in `running`, so check `status` on the create response to confirm that work has started.